The testdino-manual-tests skill belongs to the TestDino plugin in the anthropics/claude-plugins-community GitHub repository. It is meant for users who want to create, update, or browse manual QA test cases and suites in TestDino. Its scope stops at the cases and suites themselves. Manual execution runs are treated as a separate workflow, and the skill says those should use TestDino's manual-run tools instead.